**Non-finite floats in a Python-to-TypeScript port**

The rulebook-guided port of toml 0.10.2's encoder turned infinity into invalid TOML and deferred the problem with a `TODO(port)`:

```
_dump_float(Infinity) → "Infinity"
```

Python and TOML both use `inf`. Since `str(float)` and `String(number)` format differently, a new rulebook row in section S2 was proposed requiring `nan`, `inf` and `-inf`, with deferral by TODO ruled out because the mapping is closed-form. Leftover exponent differences like `1e-05` against `0.00001` would be listed and accepted with a marker. This is Amendment 3 of the run1-toml difference report in Anthropic's code-migration-kit-with-claude-code repository.